**Look, confirm or sync everything**

A hotel concierge product keeps its Claude Managed Agents definitions in git. Its developer wants to attach a full list of intended changes to a pull request, apply two files after approval, and later bring everything up to date. `ant apply`, in Anthropic's `ant` CLI 2.18.0 or later, has a form for each step.

```sh
ant apply --dry-run -v agents/summarizer.md environments/cloud.yaml
ant apply agents/summarizer.md environments/cloud.yaml
ant apply
```

The first prints the plan with every field and changes nothing. The second prints the plan and then asks (y)es / (n)o / (d)etails, a prompt that needs a terminal. Without a terminal, `ant apply` prints the plan and exits, applying only with `--yes`. The third, with no arguments, reconciles every file already tracked in `claude-lock.json`, where `ant apply` records resource IDs.